A mid-conversation system message, a `role: "system"` entry appended to `messages` in the Claude Messages API, preserves the prompt cache when caching is enabled through `cache_control`. Appending it alters nothing in the turns already cached, which stay byte-identical. The request that introduces the instruction therefore reads those turns from cache and does not process them again. Supported models include Claude Opus 5.6.